Omar operates the browser behind an agent that checks supplier websites. After each action he writes a paragraph of his own telling Claude which pages are open and whether a file began downloading. The `browser_state` block in the Claude API's beta Messages endpoint replaces that paragraph. Placed in the `content` array of a `tool_result`, it reports the caller's browser state after a browser toolset member call: every open tab, which tab is active, and side effects such as tabs opened or download state changes. The server renders the model-visible text from the block, and the model never sees the raw fields. Two limits apply. Each `tool_result` may hold at most one `browser_state` block, and only a non-error result that answers a browser toolset member `tool_use` may include it, so Omar leaves it out when a call fails.